**`@anthropic-ai/sdk/resources/beta` holds every computer tool input type**

`@anthropic-ai/sdk/resources/beta` is the TypeScript import path for the input type of each tool in the beta computer toolset, and `anthropic.types.beta` plays the same role in Python. The rule has no exception for `screenshot`, `cursor_position`, `left_mouse_down` and `left_mouse_up`. Those four tools have no input fields, yet their input types come from the same place as the types for clicks and key presses.

```typescript
import type {
  BetaComputerCursorPositionInput,
  BetaComputerKeyInput,
  BetaComputerLeftClickInput,
  BetaComputerScreenshotInput,
  BetaComputerTypeInput
} from "@anthropic-ai/sdk/resources/beta";
```